Kwame is building an internal dashboard for a game studio. One column should show, for each agent, the identity its runs execute under, and he wants to know how many cases his parsing code must handle.

Two cases cover it. The beta Claude Managed Agents API returns this information as `BetaManagedAgentsExecutionIdentity`, the execution principal for runs of an agent as it appears in API responses. The value is a union: either a `BetaManagedAgentsAWSRoleExecutionIdentity` or a `BetaManagedAgentsServiceAccountExecutionIdentity`.

So Kwame writes one branch for an AWS role and one for a service account. He should keep these response types apart from the similarly named parameter type, `BetaManagedAgentsExecutionIdentityParams`, whose options are `service_account` (the default) and `aws_role`. The name without the `Params` suffix is the one describing what comes back in responses.